The MCP Enterprise Interest Group provides structured input from enterprise practitioners to other groups in the Model Context Protocol (MCP) community. Recipients include the Authorization Interest Group (Authorization IG), the Security IG and the Gateways IG, along with other groups. The input concerns enterprise-specific requirements, and this part of the group's scope is called Recommendations to Working Groups.